An insurance company's archive identifies each Claude conversation by user plus start time. Months later the same conversation appears twice with different start times, and another has vanished from the feed.

Both symptoms follow from how the Compliance API, offered to Claude Enterprise organizations, timestamps local sessions, meaning those run on users' machines. `created_at` is the time of the earliest call still retained and `updated_at` is the time of the last call, both in UTC. When old calls pass the retention period, `created_at` moves forward. `updated_at` stays tied to the most recent call. After the final call ages out, the session is no longer returned.

Since the start time can differ between walks of the list, deduplicate on `id`. In Python, with `sessions` holding the collected `data` entries:

```python
archive = {}
for session in sessions:
    archive[session["id"]] = session
```